**`--add-dir` and file watching in Claude Code**

`--add-dir` adds a directory to a Claude Code session at launch and loads three of its folders: `.claude/skills/`, `.claude/commands/`, and `.claude/agents/`. Only one of the three is watched for changes. Claude Code watches the added directory's `.claude/skills/`, where skills (folders holding a `SKILL.md`) are stored. It doesn't watch `.claude/commands/` or `.claude/agents/` in that directory, so after changing a command file or an agent file there, restart the session.